**Recognizing that Claude wants a file operation**

After sending a Claude Messages API request that includes the text editor tool, an application must tell whether the reply asks it to act on a file. The request to act is a content block like the one below, and it is not always the first item in `content`, since explanatory text can precede it. The block names `str_replace_based_edit_tool` and has the type `tool_use`. The response as a whole signals the call through its `stop_reason` field, set to `"tool_use"`.

```json
{
  "type": "tool_use",
  "id": "toolu_01AbCdEfGhIjKlMnOpQrStU",
  "name": "str_replace_based_edit_tool",
  "input": {"command": "view", "path": "primes.py"}
}
```